`start_page_number` and `end_page_number` give the page range of a `page_location` citation, the format that the Claude API's citations feature uses for PDFs. Numbering begins at 1. The end value points one past the last cited page. In the Claude Cookbook's Citations notebook, which uses `claude-sonnet-5-5` and the Python SDK, two passages from Amazon's 2023 shareholder letter were found on page 1 alone, and both citations carried these values:

```json
"start_page_number": 1,
"end_page_number": 2
```